**`alwaysLoad: true`, named servers and tool search: the 2-second wait**

When `options.mcpServers` has no stdio, HTTP, or SSE server, the Claude Agent SDK's first turn waits up to 2 seconds for a plugin or settings-file MCP server that sets `alwaysLoad: true` or is named, for example by listing its tools in `allowedTools` (naming had no effect before v2.1.284). Other servers get no wait. All of them get up to 2 seconds if tool search is off, the model lacks it, or `ANTHROPIC_BASE_URL` points to a gateway with `ENABLE_TOOL_SEARCH` unset. Servers with a cached tool list or the `permissionPromptToolName` tool follow other rules.